**In Python, what's the equivalent of the Console's "Sealed Safety Data storage" dropdown?**

It's `inference_data_privacy.safeguards_storage`, set through the Admin API's `POST /v1/organizations/workspaces/{workspace_id}`. For Enterprise Frontier Safeguards (EFS, beta), use type `external` with the `id` of your activated External Storage, Anthropic's record of your Cloud Storage bucket:

```python
client = anthropic.Anthropic()

workspace = client.beta.organization.workspaces.update(
    "wrkspc_01AbCdEfGhJkLmNpQrStUvWx",
    inference_data_privacy={
        "safeguards_storage": {
            "type": "external",
            "external_storage_id": "estrg_01SDCCSbTxrXDpWc1phhtcfK",
        },
        "human_review": {"type": "disabled"},
    },
    betas=["efs-2026-10-01"],
)
```

The bucket's status becomes `active`, and you can no longer delete the External Storage. The attach doesn't take effect right away, so confirm that objects arrive before sending traffic that you need stored in the bucket.